**Claude did not open after a cancelled Google prompt**

Dismissing Google's permission review has a direct result in Docs, Sheets, and Slides: the Claude sidebar stays closed. Google can present that review ahead of opening the beta Claude for Google Workspace extension. It should not appear for people who meet two conditions, namely that an admin installed the extension on their behalf and that the admin has granted the permissions already.